Two drafts of a policy change are up for a vote at a company that runs a subtitle-editing tool on Claude. One lets in Anthropic's whole AWS account, and the other lets in less. The developer is asked which draft is known to work.

The change is an exception in a resource control policy (RCP) that denies outside principals, needed so that Anthropic can reach the bucket used as customer-owned storage for Enterprise Frontier Safeguards (EFS, in beta). Her accurate answer has two parts. A narrower exception should be enough. However, Anthropic has seen the Claude Console's **Test setup** check pass only with the account-wide exception, which exempts every principal in account `804820989669` for everything the statement covers.

So the broad draft is the one with an observed pass. If the team picks the narrow draft, running **Test setup** shows whether a policy still blocks Anthropic.